A later task in a Claude Cowork project can draw on context from the tasks that ran in that project earlier, while a task in a different project gets none of what Claude learned there. For example, context picked up in a project for a quarterly report is not applied in a separate project for event planning. This behavior comes from project memory, which is enabled for classic Cowork projects.